**Can I get Claude Code to warn whenever it hardcodes one of our API key prefixes? I have the security-guidance plugin.**

Yes. Create `.claude/security-patterns.yaml` with a top-level `patterns:` list of regex or substring rules:

```yaml
patterns:
  - rule_name: internal_api_key
    substrings: ["sk_live_", "AKIA"]
    reminder: "Hardcoded API key prefix. Load credentials from the secret manager."
```

These rules join the per-edit pattern check, which scans content that Claude writes to a file. They run as deterministic string matches alongside the built-in patterns, with no model call. The check happens after the edit lands and appends the warning to Claude's context, so it does not block the write. YAML files require PyYAML to be importable; `.claude/security-patterns.json` accepts the same schema on any Python install.